An orchard co-op merges with a neighbor and inherits a cold-storage monitoring server at `198.18.4.20`. The co-op's logistics agent should read from it while still using two older tool servers at `192.168.1.x` addresses.

With MCP tunnels on Claude Platform (research preview), the proxy that dials upstream MCP servers accepts only RFC1918 private addresses by default, and `198.18.4.20` is outside them. The setting for a legitimate exception is `upstream.allowed_ips` in `config/mcp-proxy.yaml`. It takes CIDRs (address ranges in slash notation), and the right entry is the narrowest one that covers the server. Setting the list replaces the RFC1918 default rather than extending it, so the range used by the older servers goes in as well:

```yaml
upstream:
  allowed_ips:
    - 198.18.4.20/32
    - 192.168.0.0/16
```

The first entry admits the inherited server, and the second keeps the existing ones reachable.